Removed hosts are restored near the end of a certificate option change on an MCP tunnel in Claude Enterprise. A host may have been removed to stay within three tunnel clients (pods and hosts) or to remove the first install early. If the second install, which uses the new option, has passed the setup page's tool call test, add any such host back and use the second install as its first host.